# The pass rate fell after a Claude API cost change: where to look

On the Claude API, a change that saves money and gives back accuracy should be reverted. The table pairs four cost levers with the condition that explains a quality drop after adopting each.

| Change made | Intended workload | What to check |
|---|---|---|
| Reference document moved behind a tool or skill | A large document sent in every prompt | Whether failed cases hinge on rules the model has to go looking for, or whether each call needs most of the document |
| Server-side context editing or compaction, or a client-side prune | Bulky results accumulating over a long loop | Whether the cleared content was still needed |
| Advisor tool on a cheaper driver model | Mostly routine cases with a few hard ones | Whether a cheap signal gates the consult; without one, the driver must spot hard cases itself |
| Tool loop flattened into one Batch API request by pre-fetching inputs | Work with no one waiting | Whether flattening changed how the model reasons |

A client-side prune deserves a second check. On models that run the preserved-thinking check, editing earlier turns from the client invalidates later thinking, so the prune must be gated on those models and should happen at natural boundaries.

Some of these levers can also disappoint without touching the score. Every history edit, on the server or the client, breaks the prompt cache from that point, and short loops do not justify editing or compaction. Tool search with `defer_loading`, the on-demand lever for many or heavy tool schemas, is overhead under roughly 10K schema tokens. The Batch API is the wrong place for any request that a user is waiting on.